Claude is replying in a podcast network's guest-booking Slack channel, and the developer on call is puzzled: her script switched Claude off there on Tuesday, and the call succeeded. A producer admits he turned Claude on in claude.ai on Wednesday.

That outcome is expected while Claude Tag read-only mode is off. A person's manual change stands over what a pipeline set, until the pipeline sets the value again. A pipeline is the scripts or Terraform configuration that call the Claude Tag API, which is in beta for Claude Enterprise organizations only.

Running the script again turns Claude back off in that channel. To stop a repeat, an organization owner turns on **API / Terraform read-only mode** on the **Advanced** tab of Claude Tag's **Slack** page. With the mode on, claude.ai refuses the producer's change, subject to the exceptions in the Claude Tag read-only mode rules.